`strict`, `cache_control` and `input_examples` are three optional fields of the custom `Tool` object in the Claude Messages API. `strict` is a boolean that, when true, guarantees schema validation on tool names and inputs. `cache_control` takes a `CacheControlEphemeral` or null and creates a cache control breakpoint at that content block. `input_examples` is an array of maps.

```
strict: optional boolean
cache_control: optional CacheControlEphemeral or null
input_examples: optional array of map[unknown]
```